**Why a Claude sign-in integration may need updates**

An endpoint, a parameter, or a behavior that a developer relies on for Claude-account sign-in today can be different later, and the software might not be fit for production. The reason is that Anthropic offers signing in with Claude as prerelease software, called a Beta Service. Two sets of terms cover it: the Service Specific Terms, and the agreement that the developer has with Anthropic, for example the Commercial Terms of Service.